Caching tool definitions is one of the extensions that the Claude Cookbook recipe "Tool search with embeddings" (November 24, 2025) suggests for its client-side tool search, in which Claude calls a `tool_search` tool to discover other tools. The advice targets the definitions that are used frequently. Keeping those in a cache reduces the number of repeated searches.